**Test plan: behaviour of a Go handler for Claude Managed Agents events**

*Scope.* The handler under test reads a Claude Managed Agents session stream with the Go SDK (beta). It takes `current := stream.Current()` inside a `for stream.Next()` loop labelled `events:` and switches on `current.AsAny().(type)`. The switch has five cases, all types from the `anthropic` package.

| Event | Expected outcome |
|---|---|
| `BetaManagedAgentsAgentMessageEvent` | Text is printed and the loop continues |
| `BetaManagedAgentsAgentToolUseEvent` | The tool name is printed and the loop continues |
| `BetaManagedAgentsSessionErrorEvent` | The error is printed and the loop continues, as work can stay open |
| `BetaManagedAgentsSessionStatusIdleEvent`, stop reason `"requires_action"` | The loop continues, since the session is waiting on the client |
| `BetaManagedAgentsSessionStatusIdleEvent`, any other stop reason | `break events` |
| `BetaManagedAgentsSessionStatusTerminatedEvent` | `break events`, with no condition |

The idle type needs two rows because its exit is guarded by `if event.StopReason.Type != "requires_action" { break events }`.

*Paused tool calls.* An event whose `EvaluatedPermission` equals `BetaManagedAgentsAgentEvaluatedPermissionAsk` is waiting for the client's decision. Cover both causes of that value: a call under `always_ask`, and a call under `auto` that received no determination. The handler must treat them alike, using this logic, in which `approve` is a function written by the application:

```go
result := anthropic.BetaManagedAgentsUserToolConfirmationEventParamsResultDeny
if approve(current) {
    result = anthropic.BetaManagedAgentsUserToolConfirmationEventParamsResultAllow
}
confirmation := &anthropic.BetaManagedAgentsUserToolConfirmationEventParams{
    ToolUseID: current.ID,
    Result:    result,
}
```

Assert three things. `ToolUseID` in the confirmation that was sent matches the `ID` of the paused event. `Result` is allow only if `approve` returned true. In an unattended configuration `approve` returns false, so the call is denied.